Marcus administers Claude Code for a university research computing group. The organization has chosen a value for one setting, and he wants that value to act as an upper limit, whatever the other layers of settings contain.

A managed mod can do this through a `settings.read` hook. In Claude Code mods, `settings.read` hooks now receive each settings layer, and they can rewrite the merged settings, the combined result of those layers. Seeing the layers lets the hook find the organization's value, and rewriting the merged result lets it hold the final value to that limit. The claude.com changelog gives this as the use: a managed mod can make an organization's setting a ceiling. Marcus would put the logic in the `settings.read` hook of a managed mod.